# Worked Example: Logging and Measuring a Zoom Cobrowse Session

Consider a support team that follows the co-browsing guide in the partner-built Zoom plugin (`anthropics/knowledge-work-plugins`) and uses the Zoom Cobrowse SDK to view customers' browsers. A customer needs help with a multi-step insurance application. That is one of the guide's three illustrative scenarios. The others are technical troubleshooting, where the agent shows a navigation path with the pointer and no screen sharing software is needed, and onboarding, where a specialist starts the session and the customer joins via PIN.

**The log.** The app tracks all sessions with its own function, `logCobrowseSession(caseId, userId, role)`. Each record inserted into the app's database holds the case ID, the user ID, a timestamp, `sessionType: 'cobrowse'` and a role label. Role 1 becomes `'customer'` and any other value becomes `'agent'`, so the customer's token request and the agent's token request produce differently labeled records.

**The analytics event.** Per-session figures are sent separately. The guide's sample values are these:

```javascript
const metrics = {
  sessionDuration: calculateDuration(startTime, endTime),
  issueResolved: true,
  customerSatisfaction: 5,
  formFieldsCompleted: 12,
  annotationsUsed: 8
};

analytics.track('cobrowse_session_completed', metrics);
```

In this sample the issue was resolved, satisfaction was 5, the customer completed 12 form fields and 8 annotations were used.

**The key metrics.** For tracking cobrowse effectiveness overall, the guide names five measures:

1. Average session duration
2. Issue resolution rate
3. Customer satisfaction (CSAT)
4. Time saved versus phone support
5. Conversion rate (form completion)